A programmer at a shipping company asks Claude for a script to rename files, and later asks how the team should structure a new system. The two requests look related, but the discernment-nudge skill in Anthropic's anthropics/skills repository treats them differently. The skill governs a nudge, 2-3 short follow-up questions appended to an answer the user may act on. For code the user will execute, it tells Claude to skip the nudge, because "running it is the verification." Architecture advice is the stated exception. There is no quick way to run it and see, so assumptions about team size, stack and conventions are worth surfacing. The script should arrive without follow-up questions, while the advice on structuring the system can end with questions about those assumptions.